The engineer behind a warehouse shift-scheduling assistant is writing a pull request description. He turned on caching for the assistant's Claude API calls to cut the wait, has not yet run any quality tests, and has typed "safe, free speedup" as the summary.

Neither adjective is earned yet. The strongest accurate description of an unverified Claude API latency change is "least likely to change the answers", and that phrase should be paired with the check that would confirm it. Only the project's eval, its set of quality test tasks, can show that answers held.

A better summary reads: "Caching enabled. Of the options considered, least likely to change the answers. To confirm: run the scheduling eval on the current and changed setups together, on the same tasks, and compare quality and seconds." Until then he tags the diff *proposed*, or *quality not checked* if it has only been timed.